**Ask an engineer: "My progress updates go nowhere"**

*My Python agent renders video with an async tool on the Claude Messages API. I started from the sample async tool loop, and the renderer logs a line for each finished scene. Claude only ever sees the final result. Did I break something?*

No. The sample is kept short on purpose, and progress updates are one of the things it omits. It also omits user messages after the first, recovery once the SDK's retries are spent, the cases for server tools, the MCP connector and programmatic tool calling, and the `thinking` parameter and `fallbacks`.

Two functions need work. The first is `take_finished`, which waits for results and collects them. It only handles calls that finish, so your scene lines never reach it. Make it handle new output as well, and collect that output.

The second is `add_results`, which puts results into `messages`. It has to follow the rules that apply after a response from Claude is left out of `messages`.

*Can `add_results` check `status` to spot an update?*

That won't work. An async call is first answered with a `tool_result` whose `status` is `"running"`, and a progress update carries the same `status`. "The render has started" and "scene 4 is done" look identical in that field. `add_results` must still tell a call's first running result from a progress update, so your code needs some other way to know which one it has.